A university course catalog assistant silently drops any request to open an off-campus site. Claude gets no explanation for the blank result, and the developer wants it to be told why.

A URL policy in the browser toolset, a beta feature of Anthropic's Python and TypeScript SDKs, carries that explanation. Before the driver's `navigate` method runs, the SDK calls the policy with two arguments: the call's `BetaURLContext` and the URL exactly as Claude wrote it. Returning nothing allows the URL. Raising `ToolError`, or throwing it in TypeScript, refuses it. In that case `navigate` doesn't run, and Claude reads the error's message.

In this Python version, `on_campus` is the developer's own check.

```python
from anthropic.tools import ToolError
from anthropic.tools.browser import BetaURLContext


def url_policy(context: BetaURLContext, url: str) -> None:
    if not on_campus(url):
        raise ToolError(f"blocked: {url} is not a campus site")
```